**An unfinished Claude turn with nothing to resume it from**

Suppose a response stops partway through a turn and your application holds no token that could pick it up. Check first for special cases: a full context window calls for a shorter conversation and a fresh start, while `end_turn` and `tool_use` stops follow their own procedures. Otherwise you can resend an earlier resuming request, begin the turn anew, or send a message that asks Claude to carry on. These are the no-token choices in Resumable Messages (beta header `resumption-2026-10-08`) on Claude Platform.